**Q: Our Claude Enterprise "Analysts" group has the wrong custom role attached. Which Admin API call swaps it for another one?**

There isn't one. In a Claude Enterprise (claude.ai) organization, both the custom roles and their attachment to groups are managed in claude.ai organization settings, at https://claude.ai/admin-settings. The Admin API reads this configuration but cannot change it, so the swap has to be made there.

What the API can do is confirm the result. `GET /v1/organizations/rbac_groups/{rbac_group_id}` reads the group and the custom roles attached to it, using an Enterprise Admin API key with `read:rbac_groups`. `GET /v1/organizations/rbac_roles/{rbac_role_id}` reads a role and accepts `read:members`. Groups themselves can be created, renamed and deleted through the API, but that write access doesn't extend to roles or role attachments.